**Is there a scripted way to replay the sample conversations for the travel example in anthropics/commerce-agents?**

The `scripts/smoke_chat.py` script does that for ACME Travel:

```bash
scripts/smoke_chat.py --vertical travel
scripts/smoke_chat.py --vertical travel --merchant
```

The first form runs the three sample storefront turns from the travel README: planning a long weekend in Lisbon, comparing the chosen stay with a refundable alternative, and adding the refundable stay. The second runs the five sample portal turns. In those, the merchant asks about two stays pacing soft, has a rate cut staged, and approves it in chat, which applies nothing until the change is approved on its card. The last two turns, a campaign draft and a review of listings, follow that approval.